**Q: My wrapper script runs `decode-token` and it succeeds, so the token is fully validated and I can skip any other checks, right?**

No. In a Claude Code self-hosted environment (public beta on Team and Enterprise plans), wrapper scripts run inside the session before Claude starts. They can use the runner binary's `self-hosted-runner decode-token` subcommand instead of a JWT library, but its checks are partial. It strips the `sk-ant-cc-` prefix, verifies the signature against Anthropic's JWKS endpoint, checks expiry, and prints the claims as JSON.

It doesn't check `iss`, `aud`, or `ccr:role`. When your wrapper's auth decision depends on those claims, read them from the printed JSON and compare them explicitly: `iss` should be `ccr`, `aud` should contain your `ccpool_...` environment ID, and `ccr:role` should be `session_worker`.